**The new `ca.crt` and its directory**

`ca.crt` is the file name under which you save the new certificate authority (CA) certificate while replacing the CA of a server certificate you supplied to a Claude Enterprise MCP tunnel. It goes in a new directory. The CA it represents is dedicated to the tunnel. Later in the procedure, this file is what you check the renewed server certificate against.